**What breaks if we move our Claude Managed Agents sandboxes onto our own infrastructure?**

*We're on Claude Models on Google Cloud (Anthropic managed) and want to know the catches before we plan the sprint.*

Plan around two gaps. Self-hosted sandboxes (beta) are available for Claude Managed Agents on this offering, but memory stores (beta) aren't supported inside them. Any session that relies on a memory store has to run in a cloud environment instead.

The second gap is the worker. The pre-built self-hosted workers, which ship in the `ant` CLI and in the Python, TypeScript, and Go SDKs, don't support Claude Models on Google Cloud (Anthropic managed). Budget time to implement your own worker, which calls the Environments Work endpoints directly.